**Q: I'm new to the Small Business plugin from Anthropic and want to set up a recurring report. How often can it run, and what can it measure my results against?**

Those two choices are the Cadence and Comparison fields of the report spec, the definition that the plugin's report-builder skill settles before pulling data. Each field has four options:

```
Cadence:      one-off | weekly | monthly | quarterly
Comparison:   <prior period | same period last year | target | none>
```

Cadence is therefore one-off, weekly, monthly or quarterly. Comparison is the prior period, the same period last year, a target, or none. One of the skill's sample specs pairs the cadence "weekly, Monday" with the comparison "same 7 days last year", and another pairs "monthly, first business day" with "prior month".